A freelance developer built a multi-turn research assistant under his own account and saved the conversations, including the model's reasoning output. His client now wants to continue those conversations from the client's own account, and he asks whether the saved reasoning can be passed along.

The pieces of reasoning output are called thinking blocks, and Claude Sonnet 5.5 restricts who can return them. With Claude Sonnet 5.5, thinking blocks can be sent back only from the account that produced them, or from a linked account.

The answer therefore depends on how the two accounts relate. If the client's account is linked to his, it can send back the thinking blocks that his account produced. If it is not linked, it cannot send them back to `claude-sonnet-5-5`. He checks this before planning the handover.